**The rejection point moves with how a TypeScript stream is read**

Code that only awaits the final message sees an unparseable-JSON error on that call, while code that also iterates events sees it inside the loop. To be safe in both styles, a TypeScript client of the Claude API using `eager_input_streaming` wraps all consumption of the stream in a single handler. The timing has one cause: the SDK materializes tool input when `content_block_stop` arrives.

```typescript
try {
  for await (const event of stream) { /* render progress */ }
  const final = await stream.finalMessage();
} catch (err) {
  // parse error: capped retry; typed API errors: rethrow
}
```